Lucia's company has invested in following a specification from the Model Context Protocol (MCP) project. A colleague suggests that participating firms promise each other never to adopt a rival approach, and that they pressure a vendor whose product ignores the specification to withdraw it.

The MCP Antitrust Policy prohibits both ideas. The project may establish standards, technical requirements and specifications, which the policy collectively calls "requirements". Participants, however, shall not enter into agreements that prohibit or restrict any participant from establishing or adopting other requirements. They also shall not make any effort, directly or indirectly, to prevent a firm from manufacturing, selling or supplying a product that does not conform to a requirement. Lucia's company can keep following the specification, but it cannot join such a pact or try to block the vendor's product.